The `handle()` method of `TracingMiddleware`, an Anthropic PHP SDK middleware class, adds an `x-trace-id` header and forwards the modified request through `$next`, the closure that runs the rest of the chain and sends it. The header value is eight random bytes encoded as hex. Registering an instance in the client's `middleware` request option applies it to every HTTP request from that client.

```php
use Anthropic\Middleware;
use Psr\Http\Message\RequestInterface;
use Psr\Http\Message\ResponseInterface;

final class TracingMiddleware implements Middleware
{
    public function handle(RequestInterface $request, \Closure $next): ResponseInterface
    {
        return $next($request->withHeader('x-trace-id', bin2hex(random_bytes(8))));
    }
}

$client = new Client(requestOptions: ['middleware' => [new TracingMiddleware()]]);
```